An engineer running a nightly pipeline receives long lists of decimal numbers in every reply from a text-to-vector service. She asks whether the vectors can be delivered in a compressed form instead.

Voyage AI's HTTP embeddings API has an optional string argument for this, `encoding_format`, which sets the format in which the embeddings are encoded. The Claude Cookbooks embeddings guide says Voyage currently supports two options. If the argument is not specified, it defaults to `None` and the embeddings are represented as lists of floating-point numbers. If it is `"base64"`, the embeddings are compressed to Base64 encodings. She adds it to the JSON body:

```bash
curl https://api.voyageai.com/v1/embeddings \
  -H "Content-Type: application/json" \
  -H "Authorization: Bearer $VOYAGE_API_KEY" \
  -d '{
    "input": ["Sample text 1", "Sample text 2"],
    "model": "voyage-2",
    "encoding_format": "base64"
  }'
```